# Design note: displaying MCP directory listing changes in an admin timeline

A timeline built on the Compliance API feed (`GET /v1/compliance/activities`) shows changes to an organization's MCP (Model Context Protocol) directory listing from `mcp_directory_server_updated` activities. The design splits the `action` field into two lanes.

**Content lane.** `submitted` is shown as "draft sent for review". `pending_edit_discarded` is shown as "unpublished edit discarded". `edited` is shown as "saved" and never as "live", for two reasons. The save may concern the information kept for the listing's review and not the listing itself, and most edits to an already published listing go on to wait for review.

**Credential lane.** `credential_set` indicates that a sign-in credential was stored for the listing, `credential_rotated` that a stored one was replaced, and `credential_cleared` that a stored one was removed. The timeline doesn't infer the earlier state from these names, because their meanings widen when it isn't known what was stored before. In that case a "set" may describe a client ID already in place, a "rotation" may be the first time the credential was stored, and a "clear" may have removed something that wasn't there. A rotation with no earlier set is therefore not flagged as a gap.

**Detail shown per credential row.** The row displays `credential_types` when that optional array is present. Its entries name the kinds of credential that changed and are drawn from `client_id`, `client_secret`, `header` and `unspecified`. No columns are reserved for the credential value, the client ID or the header name, since the activity records none of them.